**Q: Should the `clid_...` value for our Linked billing app go in the secrets vault?**

It doesn't need secret handling, because it is public. A value that starts with `clid_` is the client ID of your Linked billing OAuth app (beta), and you can copy it from the top of the app's page in the Claude Console. Every request to `auth.claude.com`, Anthropic's authorization server, carries it, and that includes the redirect that sends a customer to the approval page. Proof that a request really comes from your app is a separate job, done by the client assertion: a short-lived JWT that your identity provider issues to your back end.